Max output for Claude Fable 5 is 128K tokens, a figure that refers to the synchronous Messages API. A larger limit of up to 300k output tokens exists in beta on the Message Batches API with this header:

```
output-300k-2026-03-24
```

Claude Fable 5 is absent from the supported models. They are Claude Opus 5.5, Claude Opus 5, Claude Opus 4.8, Claude Opus 4.7, Claude Opus 4.6, Claude Sonnet 5.5, Claude Sonnet 5, Claude Sonnet 4.6 and Claude Haiku 5.5.